Farid evaluates models for his company's procurement team. He copied an agentic search script, changed only the model name, and now cannot match the published score for the new model.

The Claude Cookbook's agentic search harness for the Claude Messages API matches a system-card configuration, and those settings do not automatically carry over. Reproducing a different Claude model's score requires the effort tier and the compaction trigger from that model's model card. Effort tells Claude how hard to work, and the trigger is the input-token count at which server-side compaction (beta) summarizes the history. Model card numbers are reported at the model's highest effort tier.

These are the harness's Python values:

```python
MODEL = "claude-sonnet-5-5"
OUTPUT_CONFIG = {
    "effort": "max",
    "task_budget": {"type": "tokens", "total": 3_000_000},
}
COMPACTION_TRIGGER = 200_000
```

When Farid changes `MODEL`, he looks up that model's card and sets `effort` and `COMPACTION_TRIGGER` accordingly.